**How to change the served version of an organization's Plugin with curl**

These steps use the Update Plugin endpoint of the Claude Plugins API, which is open to Claude Enterprise organizations only (not to Claude Console organizations or to those with HIPAA readiness enabled). The request pins the served version, meaning the stored version that members receive, and pinning cannot currently be reversed.

1. Get an Admin API key that carries the `write:plugins` scope. That is the credential this endpoint accepts.
2. Collect two IDs. The Plugin's ID starts with `plugin_` and goes in the path as `plugin_id`. The version's ID starts with `pluginver_` and goes in the body as the string `served_version_id`. Name a specific version, because `latest` is not accepted.
3. Choose the headers. The `anthropic-beta: ce-plugins-2026-09-01` header is accepted but optional. If you leave it out, you must send `anthropic-version`, as the request below does.
4. Send the request:

```bash
curl https://api.anthropic.com/v1/organizations/plugins/$PLUGIN_ID \
    -H 'Content-Type: application/json' \
    -H 'anthropic-version: 2026-10-21' \
    -H "Authorization: Bearer $ANTHROPIC_API_KEY" \
    -d '{
          "served_version_id": "pluginver_01KaZmQpRsTuVwXyZ2b4c6d8"
        }'
```

5. Read the response. Success is HTTP 200 with the Plugin object in the body. Among its fields are `id`, `name`, `display_name`, `components`, `content_scan`, `marketplace_id` and `owner`, along with the three version fields `latest_version_id`, `served_version_id` and `served_version_pinned`.